Midway through a long Claude Code session, Viktor learns that his Go code intelligence plugin, `gopls-lsp`, can't find its language server. He installs the missing `gopls` binary from another terminal window and wonders whether he has to quit and start over.

That depends on where the binary landed. After a missing binary is installed, Claude Code tries again the next time Claude edits a matching file, so asking Claude to edit a Go file may be enough.

The exception concerns `PATH`. If `gopls` went into a directory that isn't on the `PATH` of the shell Viktor started `claude` from, the running session won't find it. He then has to start a new session from a shell where that directory is on the `PATH`. Running `which gopls` in that shell before launching `claude` confirms the binary is visible.